A game studio's build engineer has left a scanning plugin untouched since installing it. He now notices a possible vulnerability in it and wonders whether a fix will be backported to the older release he runs.

The security policy of the Claude Security plugin for Claude Code says security fixes land on the latest released version of the plugin, and there are no long-lived support branches. An older install does not get its own stream of patches. The policy also tells reporters to update to the newest version before reporting. He updates the plugin first. Then he takes the plugin version from `.claude-plugin/plugin.json` for his report and sends it privately through Anthropic's responsible disclosure program, whose current channel is listed at https://www.anthropic.com/responsible-disclosure-policy.